A second-year law student has her first walk-in client on Thursday and wants help keeping the interview organized and writing it up afterward. Her school's clinic uses the legal-clinic plugin for law school clinics, found in Anthropic's GitHub repository anthropics/claude-for-legal. Its client-intake skill is meant for three moments: starting a new client intake, running an intake interview, and writing up a new client's situation. She invokes it like this:

```
/legal-clinic:client-intake
```

The command accepts an optional practice area hint as its argument, so she can add one if she already knows the area. The skill runs a structured intake with four parts: practice-area templates, cross-area issue spotting (catching legal problems outside the area the intake began in), conflict flags, and triage classification.